**"Safety Case" is jargon to me. Who creates one under Enterprise Frontier Safeguards, and what am I supposed to do with it?**

A Safety Case is a flagged case found by automated safety monitoring, which Anthropic runs. Under Enterprise Frontier Safeguards (EFS), the beta Zero Data Retention offering for eligible organizations using Claude's most capable models such as Claude Fable 5.2, Anthropic sends these cases to your organization.

Reviewing them has three parts: you receive the Safety Case, you investigate it, and you respond to it. The work belongs to people at your organization because Anthropic Human Review is always off under EFS, and reviewers at Anthropic don't handle the cases. Your team's review is one of the two parts of EFS, and customer-owned storage is the other.